Automating the workspace lifecycle on Claude Platform on AWS, from creation to archiving, calls for an IAM document that covers account-scoped operations. Since creating and listing workspaces do not respond to a workspace ARN, the resource is written as `"*"`. No action below permits a model call.

```json
{
  "Version": "2012-10-17",
  "Statement": [
    {
      "Effect": "Allow",
      "Action": [
        "aws-external-anthropic:CreateWorkspace",
        "aws-external-anthropic:GetWorkspace",
        "aws-external-anthropic:ListWorkspaces",
        "aws-external-anthropic:UpdateWorkspace",
        "aws-external-anthropic:ArchiveWorkspace"
      ],
      "Resource": "*"
    }
  ]
}
```

This JSON is the provisioning automation pattern, intended for a CI/CD role.